**Why bother logging request bodies? If something breaks my Claude API prompt cache, surely reading the code would reveal it.**

Some invalidators never appear in the code you read. Prompt caching keys on the exact bytes of the rendered prompt, and those bytes can shift for reasons a reviewer won't spot. Three common ones are serialization that isn't deterministic, a library that reorders keys or fields, and a value that stays constant within a single request but differs from one request to the next. Each looks harmless on the page. Logging consecutive request payloads and diffing neighboring pairs exposes them, because the diff works on what was actually sent: the earlier prompt should recur unchanged as the prefix of the later one, and the first place it doesn't is the bug.